The finance officer of a small charity heard that a colleague tested Claude on program attendance data. She assumes the trick doesn't carry over to her own work, which is forecasting budgets and studying donors.

It does carry over. According to Claude Academy's Claude 101 course, testing AI against previously completed work applies to any analytical task you are considering for delegation. The course names donor analysis, budget forecasting, survey synthesis and outcome tracking as examples. The sequence stays the same: test first, validate what works, then apply it with more confidence, or learn what you shouldn't delegate at all.

She can start with last year's donor analysis, giving Claude the original data and comparing its results with hers. The budget forecast then gets its own test, using a past forecast that she completed without AI.